A department head hears the same reply from every manager: nobody has time to try the new AI tools. He wants a practical way to open up that time.

Asked about this by Anthropic, Seth Hain, SVP of R&D at the healthcare technology company Epic, said it starts with leaders spending time with the tools every day. That gives them familiarity and a sense of where things are developing, which they then use to extend time to employees to explore. Epic also used an existing slot: a Friday afternoon meeting of many of its development leads. The company took one entire four-hour meeting and told the leads to sit down, experience AI for themselves, and have "that aha moment." Hain said the point went beyond those four hours, to establishing a foundation on which leadership could continue to iterate.